**Initializing twice without an `Already initialized` error**

Before release 0.3.161 of the Claude Agent SDK for TypeScript, a client that initialized a second time received an `Already initialized` error. That release replaced the error with a repeat of the original success payload by making the `initialize` control request idempotent. It also gave `ControlResponse` a counterpart to a field on `ControlErrorResponse`: `pending_permission_requests`, which is optional and so may be absent.